Pricing preferences are only one input when deciding where to access Claude. Feature availability is a second, compliance requirements are a third, and the infrastructure that a project runs on is a fourth. Claude is available on both sides of the decision, so weighing these four factors settles whether a project goes through a cloud platform or through the first-party Claude API.